Anthropic's customer story about Canva lists four things the design and collaboration company does with Claude. It democratizes prototyping, so that employees can create designs without specialized tools. It boosts engineering productivity through code generation. It lets team members quickly write copy in the correct tone and nuance, which helps with polishing content and keeping the brand voice consistent. Finally, it lets business teams create custom solutions independently.